# Which batches a Claude API request can see

Suppose one developer creates a batch of Claude Messages requests and a teammate later looks it up. If the teammate's request runs in the Workspace where the batch was created, both the batch and its results are visible, as is every other batch created there. Visibility follows the Claude Console Workspace, which is the scope for batches in the Message Batches API.